User activity, active-user summaries, and project, skill, and connector usage describe engagement and adoption in a Claude Enterprise organization. Cost and usage reports add the third kind of data, cost. All three are available from the endpoints of the Claude Enterprise Analytics API, called with a key that has the `read:analytics` scope. Two gaps apply. Customer-managed encryption keys can leave certain Cowork and Claude Code counts too low or at zero, and Claude Code used through Amazon Bedrock is absent.